Claude Opus is the most capable of Anthropic's three core model families, which are Opus, Sonnet and Haiku. Among those three it is also the slowest and has the highest cost. Opus suits deep reasoning, complex analysis, multi-step coding and nuanced writing. The current Opus model is Claude Opus 5, with the API model ID `claude-opus-5`. A separate tier, Claude Fable, sits above Opus in both capability and cost.